Someone who works with two Anthropic organizations could sign in to one and then run Terraform on a configuration meant for the other. A check on each plan guards against this: it confirms that the credentials belong to the expected organization and refuses to go on when they don't. In the beta Anthropic Terraform provider, you get that check by pinning the configuration with `organization_id`, here read from a string variable:

```hcl
provider "anthropic" {
  organization_id = var.organization_id
}
```